Three kinds of guidance help separate real vulnerabilities from false positives: patterns to drop automatically, questions that test whether a finding is a genuine vulnerability, and specific guidance for security patterns common in a given environment. Each one has its own heading, respectively HARD EXCLUSIONS, SIGNAL QUALITY CRITERIA and PRECEDENTS. Together they form the three main sections of the plain text file that the Claude Code Security Reviewer GitHub Action expects for custom false positive filtering instructions.